**Can I pick Haiku or Sonnet for SQL generation from the Cookbook's chart?**

*The chart shows Sonnet winning, so I figured that settles my model choice today.*

Those bars describe older models. In the Claude Cookbook guide "Text to SQL with Claude" (September 23, 2024), the figures are hardcoded from one recorded run of Promptfoo, an open source LLM evaluation toolkit, which compared Claude 3 Haiku with Claude 3.5 Sonnet. The guide reports that Claude 3.5 Sonnet passed the assertions more consistently in that run but incurred higher latency, cost and token usage. The token averages in the chart's data were actually close: 984 for Claude 3.5 Sonnet and 1001 for Claude 3 Haiku with all techniques combined. To get figures for current models, re-run `promptfoo eval`, replace the hardcoded numbers with your own, and weigh the tradeoffs for your use case.